**Q: Where does the OpenSTAAD MCP Server do its processing, and does it phone home?**

Bentley Systems addresses this in its Claude marketplace listing, where it calls the OpenSTAAD MCP Server "Privacy-first." The listing makes three statements: "All processing happens locally on your machine. No data is sent to the cloud. No telemetry." So by Bentley's account, the server does its processing on your own computer and has no telemetry. These are Bentley's claims about its server, which lets Claude interact with STAAD.Pro models through the OpenSTAAD API and requires STAAD.Pro installed locally and running.